**A new contractor got the `user` role in Claude Console and says Claude Code isn't part of it. I thought every member had that?**

The contractor is right. In a Claude Console organization, `user` covers playground and nothing else. The role that pairs playground with Claude Code is `claude_code_user`.

The other two non-admin roles add different permissions. `developer` can use playground and manage API keys, and `billing` can use playground and manage billing details. `admin` can do everything those four roles can and also manages users.

This list applies to Claude Console organizations only. Claude Enterprise organizations have their own set of roles, which includes owners and a primary owner, so don't carry these names over to an Enterprise setup.